**Which seat tiers did a deleted identity provider connection assign?**

A group-to-seat-tier mapping gives members of an identity provider group a seat tier. When the identity provider connection is removed from the parent organization, such mappings are removed too, and the Claude Compliance API feed (GET `/v1/compliance/activities`) reports them. For every lost mapping it shows the group in `idp_group_name`, the tier in `seat_tier`, and the organization fields `organization_uuid` and `organization_id`. The list is the optional `seat_tier_mappings_removed` array on the `org_idp_connection_deleted` activity, separate from `role_mappings_removed`, which covers roles.